**Controlling internet access for code in Claude's cloud sandbox**

Network access for sandboxed code starts switched off in an Enterprise organization using the new unified Claude experience, which merges chat and Cowork and runs longer tasks in an Anthropic-managed sandbox. Admins can widen it in steps: to package managers only, to domains on a custom list, or to all domains. The control is under Organization settings > Capabilities > Code execution and is called Allow network egress.